A product manager is preparing a release and asks which areas the legal review will cover, so that he can gather his answers before the meeting.

If his company has no review framework of its own, the launch-review skill in Anthropic's `product-legal` plugin (the Product Counsel plugin in the anthropics/claude-for-legal repository) falls back on its Eight-Category Launch Review Framework. The categories run in this order:

1. Contractual commitments
2. Privacy
3. Security
4. IP
5. Third-party interactions
6. Regulatory / sector-specific
7. Marketing claims
8. AI governance

Not all eight will need work for every release. Each category pairs a key question with an auto-skip condition, so a launch with no marketing component skips category 7, and one with no AI component detected skips category 8. He can go down the list and note which categories his release actually touches.